Suppose none of the leaf hashes you computed for an Activity Feed event leads to the signed root hash. That result means the Access Transparency log committed something other than what you received. The test works by reconstructing the event's leaf, a version byte plus canonical JSON, for each applicable version and hashing it. Each hash is then carried up the audit path from the event's index, and one match with the checkpoint's root counts as success. The audit path comes from the event's inclusion proof, fetched from the beta transparency log in the Compliance API.